**Why does the mouse wheel crawl in Claude Code inside VS Code? Shouldn't it adapt to my terminal?**

It can't fully adapt, because Claude Code has no way to detect whether a terminal multiplies wheel events. In fullscreen rendering, the research-preview mode where Claude Code handles scrolling itself, speed depends on what the terminal sends. The VS Code integrated terminal sends exactly one scroll event for each physical notch, with no multiplier, which can feel slow. Other terminals, such as Ghostty and iTerm2 with faster scrolling enabled, amplify wheel events before Claude Code receives them.

To speed things up, run `/scroll-speed` or set a multiplier:

```bash
export CLAUDE_CODE_SCROLL_SPEED=3
```